**Glossary: refusal terms in Claude Managed Agents**

**Refused turn.** A turn in a Claude Managed Agents session that was cut short by a refusal. The turn doesn't continue, and the session moves to the idle state.

**`session.status_idle`.** The session event that carries the news of a refusal. An application that wants to react to refused turns inspects this event.

**`stop_reason.type`.** One of the two places where Claude Managed Agents marks a refusal. The marker sits in the `type` field inside `stop_reason`. This differs from the Messages API, where a refusal is a 200 response whose `stop_reason` is itself the value `"refusal"`. A comparison written for Messages API responses therefore has to go one level deeper for session events.

**`stop_details.type`.** The second place where the marker can appear. Either this field or `stop_reason.type` can be the only one that shows `refusal`, so both are read.

**`beta_managed_agents_session_refusal`.** A schema for refusals in session events. The Claude API reference lists it on `beta/sessions/events`.

**`beta_managed_agents_session_refusal_stop_details`.** The second refusal schema for session events, also listed on `beta/sessions/events`. A developer who needs the exact fields of a refusal in a session looks up these two schemas. The schemas `refusal_stop_details` on `messages` and `beta_refusal_stop_details` on `beta/messages` describe Messages API responses instead.

**Fallback model.** A model that can take over a request that another model refused.

**Model fallback (self-hosted).** On self-hosted Claude Managed Agents, the server that you run can request a fallback model for you. This capability is described for self-hosted deployments.